To print an answer from the Claude Messages API in Python even when no text block came back, select by block type and supply a default. A generator keeps only blocks where `b.type == "text"`, and `next(..., "")` yields the first one's `text` or else an empty string. The blocks being filtered live in `response.content`.

```python
import anthropic

client = anthropic.Anthropic()

response = client.messages.create(
    model="claude-opus-5-6",
    max_tokens=16000,
    messages=[{"role": "user", "content": [{"type": "text", "text": "What is a termination clause?"}]}],
)
text = next((b.text for b in response.content if b.type == "text"), "")
print(f"A: {text[:200]}")
```